`x-should-retry` is the response header that decides whether a Compliance API 500 Internal Server Error should be retried. Some statuses have a fixed answer: a 409 is not retried until the conflict is resolved, and a 429 is retried after `retry-after`. A 500 has no fixed answer, so check this header on the response before sending the request again.